Nobody staffs the office of a seed-catalog company over the holiday weekend, yet its agent is due to clean up import scripts the whole time. So that the job never waits, the developer considers answering yes to anything the agent asks permission for.

For Claude Managed Agents (beta), the correct unattended answer is no. Under the `auto` permission policy, a tool call can pause for approval. The developer's event loop answers it by calling a function that they write themselves, `approve`, and sending back an allow or deny decision. When nobody is watching the run, that function should deny. Allowing every paused call is never the right implementation.

In a project that uses the Anthropic Rust SDK, the weekend version is short:

```rust
fn approve(_name: &str, _input: &serde_json::Value) -> bool {
    false // nobody is watching: deny
}
```

The loop sends a `false` result as `BetaManagedAgentsUserToolConfirmationResult::Deny` through a `user_tool_confirmation` event.